**Q: I'm using Auto mode in the Code tab of Claude Desktop on Claude for Government, yet I get a prompt for every single command in the Terminal panel. Isn't Auto mode supposed to stop that?**

Not when your **Blocked shell commands** setting has entries. Claude for Government release 2026.10.21.1 changed the Code tab in Claude Desktop to ask the member before each command Claude runs in its Terminal panel while **Blocked shell commands** lists any command. The prompt appears even in Auto mode or bypass-permissions mode, so switching between those modes won't remove it. One listed command is enough to trigger the prompt for every Terminal panel command, including commands that aren't on the list.